The join keys between the Compliance API and a SIEM (security information and event management system) are five fields on `Activity` records, the events that the Activity Feed returns:

```text
actor.user_id
actor.email_address
actor.ip_address
actor.user_agent
created_at
```

Four of them sit under `actor` and describe who acted and from which address and client. The fifth, `created_at`, supplies the time to match against SIEM events.